**Are wildcard-style authorization rules safe in 0.20.0?**

*Our custom authorization service for self-hosted Claude Managed Agents mostly matches actions by pattern, like "allow anything that's a list." We don't name individual actions, so I think the 0.20.0 renames can't affect us. True?*

No, pattern rules need their own review. Release 0.20.0 renames some actions and splits others into narrower ones, and a pattern written for the old set can grant more than you intend. Your example is a real case: in 0.20.0, allowing every `list` action lets people read each other's memories.

Go through each rule that matches actions by a pattern before you upgrade your servers. This applies when your own authorization service, or policy engine, controls access in place of the built-in roles.